Keeping individual tool executions separated from each other is work that falls wholly to you when you self-host sandboxes for the Claude Managed Agents beta. Tools there run with whatever permissions your process has, and Anthropic does not isolate them from one another. The line that explains this division is Anthropic's security boundary, which ends at the sandbox and does not extend to what happens between tools within it.